The developer of a craft brewing assistant wants a small experiment showing whether edits fail after a long chat has been automatically summarized. Anthropic's November 9, 2026 test of edits after a compaction (the Claude API's summarization at a token threshold) offers a configuration to copy:

- Messages API, on Claude Opus 5.5 and Claude Fable 5.2
- adaptive thinking at `high` effort, with no caching
- one tool defined, `tool_choice` set to `none`
- `prefix_mismatch_behavior` set to `"error"`
- a compaction trigger of 50,000 tokens, crossed by a first request of about 55,700 tokens

The reply needs a thinking block after the compaction block, so it should be inspected. On Claude Fable 5.2, the first large conversation produced none, and Anthropic replaced it with a harder question, a higher `max_tokens`, and custom compaction `instructions`. Adding a tool or rewording the system prompt on the next request got a 400 error.